**Compacting at the lowest permitted token count in TypeScript**

To have the Claude API summarize a tool runner conversation at the smallest threshold it allows, set the trigger to 50,000 input tokens. Larger numbers such as 100,000 are valid too. The threshold sits in an edit of type `compact_20260112` under `context_management`, and it is passed alongside the beta `compact-2026-01-12` in `betas`. Together these two arguments of `client.beta.messages.toolRunner` enable server-side compaction.

```typescript
const runner = client.beta.messages.toolRunner({
  // ...
  betas: ["compact-2026-01-12"],
  context_management: {
    edits: [{ type: "compact_20260112", trigger: { type: "input_tokens", value: 50_000 } }]
  }
});
```